To show activity while a quiz is being written, an e-learning developer advances a progress bar one notch for every streamed piece of JSON that arrives. She tuned it on a model later than Claude 5.5. After she points the cheaper practice tier at Claude Haiku 4.5 (`claude-haiku-4-5-20251001`), the bar's pacing no longer matches, because the JSON arrives in finer fragments.

Nothing is wrong with her connection. The quiz uses structured outputs, the Claude Platform feature that makes Claude's output follow a JSON schema, and on Claude Mythos Preview and every model numbered 5.5 or lower, structured outputs stream in smaller pieces than on later models. Haiku 4.5 is in that group.

Because piece size depends on the model, a count of pieces is a poor measure of progress across her two tiers. The bar should not assume a particular fragment size.